**Eval score in the preserved-thinking baseline**

The eval score is a third entry, recorded when one exists, in the baseline of a preserved-thinking migration, the work of stopping an application from editing history that Claude's `thinking` blocks are bound to on models like Claude Fable 5.1. It is the number that the project's eval already produced with the current harness. When it exists, it is noted before any fix, next to the share of conversations that break and the turn where each first breaks. It counts as a clean baseline only if the runs behind it got no 400s from the preserved-thinking check.